**Getting a schedule for people from Claude Sonnet 5.6**

A manager who wants a schedule for a human team should tell Claude Sonnet 5.6 who will carry out the task and should request the timeline explicitly. A prompt might say that three developers will build the feature and then ask how long each phase will take them. Naming the workers matters because of how the model reasons about duration: when handed a task, Claude Sonnet 5.6 usually treats itself as the one doing it in its time estimates.